**Q: I've got Owner access to Claude Enterprise and I'm itching to start configuring. Which setting do I open first? We're only enabling one team, if that matters.**

Hold off on settings and write a rollout objective first: what your company is truly trying to achieve with Claude Enterprise. A useful objective has two halves, namely what success looks like and any constraints particular to your company or its teams.

A narrow mandate doesn't change the process. Whether the aim is broad transformation or something smaller (a specific team, a specific workflow, or a commitment leadership already made), the same five decisions apply: Structure & Identity, Access, Governance, Spend, and Visibility. The objective shapes how you make them, and you hold each decision against it.